Someone writing a policy service wants to read the contents of outgoing POST requests before approving them, and needs to know how much data might arrive. In srt-proxy, the standalone proxy of Anthropic's Sandbox Runtime, that service is the decider: a separate process that rules on every request the proxy would forward. The decider asks to see a body with `need_body`, and the body it sees is limited to the `max` it requests, which can be at most 32 MiB. A separate limit covers the request head, which may be up to 2 MiB. A head past 2 MiB is answered 400 with `X-Deny-Reason: bad_request`. Both figures are fixed in srt-proxy.